**I reused my `PostToolUse` result parser inside a `PostToolBatch` hook, since both have `tool_response`. Same name, same data, right?**

The name matches, but the shape does not. In the TypeScript Agent SDK, `PostToolUseHookInput` gives you a structured `Output` object in `tool_response`. The `PostToolBatch` hook, which runs once after all tool calls in a batch have resolved, delivers `PostToolBatchToolCall` entries whose `tool_response` holds the serialized `tool_result` content instead. Both fields are typed `unknown`, which means the declared types don't reveal the difference, so write separate handling for each hook. Note too that the field is optional on the batch entry:

```typescript
type PostToolBatchToolCall = {
  tool_name: string;
  tool_input: unknown;
  tool_use_id: string;
  tool_response?: unknown;
};
```